An engineering manager keeps hearing that the new moderation prototype "seems accurate." He wants a number, and for each miss he wants to see which rule caused it.

The Claude Cookbook guide "Content policy enforcement with Claude" measures its Python pipeline with labeled samples. Each domain ships `samples.jsonl`, which holds submissions (some with creative images) and the expected decision under that domain's policy. With `dom` as the loaded domain and `doc` as its ruleset, the loop is:

```python
for s in samples:
    image = dom["dir"] / s["image"] if s.get("image") else None
    f = extract_fields(
        s["submission"], dom["schema"], doc.get("derived_fields", {}), image_path=image
    )
    v = evaluate(doc["rules"], f, s["context"])
    ok = v.decision == s["expected"]
    fired = ", ".join(r.rule_id for r in v.fired) or "—"
```

Claude extracts the fields, the rule engine decides, and `ok` records whether the decision matched. `fired` lists the rule IDs behind it. The guide's samples are synthetic.